A cream background and pill-shaped buttons are the two examples Anthropic gives of patterns worth ruling out by name in a design prompt. The reason for being that specific is that a vaguer line, such as "avoid a generic look," tends only to trade one default style for a different default. Anthropic offers this habit of naming the styles one doesn't want as advice for design tasks given to Claude Opus 5.5.